**Choosing between Claude, traditional ML and human review for content moderation**

Content moderation means deciding which user-generated posts in an application may stay and which should be flagged. Teams usually weigh three options: a traditional machine learning or rules-based system, human moderators, or a large language model such as Claude. Four questions help settle the choice.

*How much time and budget are available?* A traditional ML system demands significant engineering resources, ML expertise and infrastructure spending. Human moderation is more expensive still. With Claude, a sophisticated moderation system can be running in significantly less time and at much lower cost.

*Do decisions need to be both insightful and fast?* Bag-of-words models and simple pattern matching often struggle with tone, intent and context. People grasp meaning very well, but every item waits for someone to review it. Claude combines semantic understanding with quick decisions, so it fits when neither quality can be given up.

*Will the rules change?* Once a traditional ML approach is established, altering it is laborious and data-intensive. Claude adapts to revised or additional policies without extensive relabeling of training data, which favors it for products whose needs are still evolving.

*How many languages do users write in?* Traditional ML typically calls for a separate model, or an extensive translation process, for each supported language. A human team has to include staff fluent in every one of them. Claude classifies content in various languages without separate models or heavy translation, which streamlines moderation for a global customer base.

If the answers are "limited," "yes," "probably" and "several," each indicator points toward Claude.